**Should I set `xhigh` effort for everything on Claude Opus 4.7, even short chat replies? And which beta header unlocks it?**

No header is involved. Anthropic added the `xhigh` effort level on Claude Opus 4.7 on April 16, 2026, with no beta header required.

Short replies aren't what it was tuned for. On the effort scale, `xhigh` sits between `high` and `max`, and its target is long-running agentic and coding tasks: work lasting over 30 minutes, with token budgets in the millions. A coding agent on Claude Opus 4.7 that spends an hour working through a large refactor fits that description, while a two-sentence chat answer does not.